**Organizations to use and to avoid for multi-platform user profiles**

User profiles attribute Claude requests to end customers. For a company that serves those customers on the Claude API and also on Microsoft Foundry, Amazon Bedrock or Claude Models on Google Cloud (Google managed), the choice of organization is fixed:

* **Use** the Claude API organization that serves the end customers, for every profile.
* **Avoid** opening a new organization for each platform.
* **Avoid** a separate organization kept for the company's own usage.

Each customer ends up with a single profile whose ID holds across the Claude API and those three platforms.